A developer evaluating travel integrations for Claude wants to see which operations are exposed for flights and for hotels before trying one out.

The LetsFG plugin's marketplace listing names its tools, the individual operations the plugin offers. Its flight tools include:

```
search_flights
search_flights_flexible_dates
find_airports
get_flight_results
get_flight_details
present_flight_options
book_flight
get_flight_booking
```

Its hotel tools include:

```
resolve_hotel_city
get_hotel_results
get_hotel_details
present_hotel_options
book_hotel
get_hotel_booking
cancel_hotel_booking
```

Both sets have tools for results, details, presenting options, booking and retrieving a booking. The listing shows `cancel_hotel_booking` for hotels and a flexible-dates search for flights. Whichever booking tool is used, LetsFG states that nothing is booked without the user's Approve click in an e-mail from LetsFG.